**Q: I run a platform team, and my impression was that Adalat AI only uses Claude Code for quick prototypes. Is that accurate?**

No, the core engineering team uses it too. Anthropic's case study lists four ways that Adalat AI's core engineers apply Claude Code: architecture validation, feature development, rapid bug resolution and an additional layer of code review. Prototyping is a separate use that belongs to the nonprofit's Zero-to-One Initiatives team, its rapid prototyping arm. For the core platform and engineering teams, which maintain and actively develop the product running in 20% of all courts in India every day, the case study reports productivity gains of around 50% with Claude Code.